The editor offers no autocomplete for the conversation history in an invoice-download bot, because its author declared the arrays as `any[]`. The bot has Claude fetch bills from vendor portals through a hand-written loop.

That loop uses the beta browser toolset of the Anthropic TypeScript SDK without the tool runner, and the SDK's beta types cover its three structures. `Anthropic.Beta.BetaMessageParam` describes messages, `Anthropic.Beta.BetaToolUseBlock` describes Claude's calls, and `Anthropic.Beta.BetaToolResultBlockParam` describes the answers. `browser` is the driver that operates the browser.

```typescript
const messages: Anthropic.Beta.BetaMessageParam[] = [
  { role: "user", content: "Open example.com" }
];
const calls = response.content.filter(
  (block): block is Anthropic.Beta.BetaToolUseBlock =>
    block.type === "tool_use" && block.toolset_name === browser.toolsetName
);
const results: Anthropic.Beta.BetaToolResultBlockParam[] = [];
```

The same loop in the Python SDK annotates `list[BetaMessageParam]` and `list[BetaToolResultBlockParam]`, imported with `from anthropic.types.beta import BetaMessageParam, BetaToolResultBlockParam`.